"Removing a permission can only make things stricter," says an administrator at a municipal library's software vendor, about to delete the rule that lets Claude read from a catalog host. That reasoning doesn't hold for Claude Tag domain entries, which are managed through the Claude Tag API, a beta for Claude Enterprise organizations only.

The rule is an allow entry with the default methods `GET`, `HEAD`, and `OPTIONS`. While it exists, Agent Proxy, Claude Tag's network layer, refuses unmatched requests to that host, such as `POST`. After deletion, access depends on the remaining entries, the credentials, and the environment, which is the sandbox that Claude works in. If the environment's network access setting permits the host, requests that were refused may get through. Deleting a block entry carries the same risk, so the administrator should check the environment's setting first in either case.